`filesystem.allowRead`, written in full as `sandbox.filesystem.allowRead`, lets commands such as `aws` and `vault` find their saved credentials in Claude Code's Bash sandbox, which hides them by default. Add the tool's location to this list in your user settings. Any sandboxed command can then read that location, not just the tool itself. If your organization restricts `allowRead` to managed settings, ask your administrator to make the change.